An administrator's Claude Code mod vets tool calls and other add-ons as they register. He copied fallback code from a command filter, including its test of whether the event had already been passed along, and wonders if he needs that test.

At `tool.check` and `plugin.register` he doesn't. A refusal returned after `next` resolved still holds at these two events, so the `.catch` handler, which answers when the hook fails, returns it without testing `next.called`. `checkTool` and `checkMod` are his hook functions:

```javascript
on('tool.check', checkTool).catch(async () => {
  return { decision: 'deny', reason: 'The tool check failed.' }
})

on('plugin.register', checkMod).catch(async () => {
  return { refuse: 'The mod check failed.' }
})
```

The second refusal has a wide effect. On Claude Code v2.1.326 or later, it keeps the other mod's whole plugin out, not only the mod.